# Identity in the Anthropic Terraform Provider

Credentials explain several rules of the Anthropic Terraform provider (beta) that otherwise look unrelated.

The first rule concerns the provider itself. Terraform runs a provider with the credentials of the user, so whoever published the provider's code is trusted with them. `anthropics/anthropic` is the sole official address, and a name that merely resembles it should be refused.

The second concerns workspaces on the Claude API. The credential picks the workspace, and the optional `workspace_id` argument does not redirect it. A mismatch between the two stops the provider. From provider version 0.2.0 there is a single exception: an API key that is not scoped to a workspace, and is not an Admin API key, operates in the workspace named by `workspace_id`.

Naming the organization is a separate step. On the Claude API the provider block needs `organization_id`, a UUID. A developer who has logged in with the Anthropic CLI sees it by running `ant auth status`, and the Claude Console lists it under Organization settings.

Cloud platforms change where identity comes from. For Claude Models on Google Cloud (Anthropic managed), the provider uses Google Cloud's credentials and refuses `organization_id` and `profile`. The block has three arguments, shown here with declared variables:

```hcl
provider "anthropic" {
  platform             = "google_cloud"
  google_cloud_project = var.google_cloud_project
  workspace_id         = var.workspace_id
}
```

Claude Managed Agents on Amazon Bedrock restricts the kind of identity. Terraform must run as an IAM role instead of an IAM user, and the provider stops unless `AWS_BEARER_TOKEN_BEDROCK` is unset.